Request sizes logged by Claude Code in inline mode and in file mode use different units, so numbers from the two modes shouldn't be compared as if they matched. Setting `OTEL_LOG_RAW_API_BODIES=1` (inline) yields a count of UTF-16 code units, while `OTEL_LOG_RAW_API_BODIES=file:<dir>` (file) yields UTF-8 bytes. Either way, the figure describes the untruncated request body, and it appears as `body_length` on the `claude_code.api_request_body` OpenTelemetry event.